What Access Transparency provides on Claude Platform is a record each time someone at Anthropic views an organization's data. The records take the form of `anthropic_access` events. Its coverage has limits: Access Transparency does not extend to every piece of data in the organization, so a record appears only where the feature covers the access.